Rolling out a managed release-gate hook for Claude Code involves two pieces: the configuration that names a script, and the script on disk. The file has to be present on every engineer's machine, and mobile device management (MDM) is what puts it there. A separate install is needed because of a limit on managed settings that arrive from the admin console, which can carry the `hooks` entry but have no means of carrying the file it points to.